Sometimes Claude on Amazon Bedrock stops writing not because it has finished or wants a tool, but because it has reached the limit on how much output it may produce. Code can detect this situation by reading the `stopReason` field that comes with the response. For a response that ran into the output limit, that field contains "max_tokens".